**When can a self-supplied MCP tunnel CA be retired?**

A passing tool call through the tunnel is the signal that the old certificate authority (CA) may go. This applies to Claude Enterprise MCP tunnels deployed with your own CA and its key, during a move to a new CA. Until that test succeeds, leave the old CA active. Afterward, give its recorded fingerprint to an Owner or Primary Owner, who opens the tunnel from **Organization settings > Tunnels** in claude.ai, finds the matching entry in the **Certificates** list, and revokes it.